A board-game rules explainer on the Claude API has a folder of speed-up diffs, each labelled by whoever wrote it. An idea that was never run carries the same confident label as the tested ones, and the maintainer wants a consistent scheme.

In a measured latency search, which weighs many changes on an eval, nobody picks the tag by feel. It follows from the change's status in the options table, which has one row per lever looked at:

- Kept, dropped or can't tell, after meeting the eval: "measured".
- Kept, dropped or can't tell, before meeting the eval: "quality not checked".
- Not tried: "proposed".

The maintainer looks up each diff's row and applies the matching tag. The idea that never ran has the status "not tried", so its diff is tagged "proposed", and its row also gives the reason it was not tried.